**There are entries in my Claude Code `/theme` list that don't look like the standard ones. I thought it only offered the built-in choices. Where are the extras coming from?**

The `/theme` list in Claude Code draws on three sources. The first is the set of built-in presets. The second is any custom theme you have defined yourself, each stored as a JSON file in `~/.claude/themes/`. The third is any theme contributed by a plugin you have installed.

An unfamiliar entry is therefore either one of your own custom themes or one that arrived with an installed plugin. Looking in `~/.claude/themes/` shows which custom theme files you have. At the end of the list you'll also find **New custom theme…**, which starts the interactive process of creating a theme of your own.